**From a typed prompt to a streaming agent**

When a user clicks **Run** on the prefilled branding prompt at http://localhost:5173, the text travels over a WebSocket to a Node.js server rather than straight to Claude. On receiving it, that server begins a streaming run with `query()`, the Claude Agent SDK function for starting the agent in TypeScript. These two moves, prompt over WebSocket and then `query()` with streaming, are the beginning of the round trip in the AskUserQuestion HTML previews demo. Any `AskUserQuestion` calls, and the user's picks, come later in that same run.